**The cosign check on our MCP tunnel release printed `Verified` three times. What's next? We pull everything from a private registry.**

Three lines is the passing result for a Claude Enterprise MCP tunnel release. The verification loop prints one `Verified` line for each artifact whose signature and provenance both check out: the Helm chart, `tunnel-gateway` and `tunnel-client`. Deploy by exactly those digests. For your private registry, copy the release to it.

Any count below three means you must not deploy that release, so find the fix for the failed verification first. Helm, Argo CD and Docker don't check these signatures for you, which is why the count needs repeating before each install or upgrade.